On his laptop, Owen's repository gives Claude a tool for reading the issue tracker, configured in a file that the whole team shares. When he hands the same work to a Claude Code project and closes the laptop, the tool is gone.

That file is `.mcp.json`, which lists MCP servers that supply tools. In Claude Code Projects (public beta), cloud threads, the cloud sessions that run each task, do not load MCP servers from a repository's `.mcp.json`. Their MCP tools come from the connectors on the user's claude.ai account.

Connectors are MCP servers connected once at claude.ai/customize/connectors, so Owen connects his tracker there. A running cloud thread picks up the new connector after the next message he sends it. At claude.ai/code he can check by opening the thread and selecting **Connectors** from the **+** menu beside its message box.